# The organization row in Claude Code Review

Claude's Code Review feature is configured in the **Repositories** table under **Organization settings > Claude Ship** on claude.ai. Besides rows for individual repositories, the table has a row for a GitHub organization, and the **Review runs** setting on that row acts on the organization's repositories as a group.

An Owner or Claude Ship admin sets it by clicking **Edit** on the row, choosing an option, and confirming. This is called covering the organization, and it requires a github.com organization, a connected GitHub account that owns it, and a monthly spend limit. From then on, reviews extend to whatever repositories in the organization the Claude GitHub App can access, including ones added afterward. Spend can rise significantly as a result.

The row works as a bulk assignment. Every time it is set, each repository in the organization adopts the chosen option, and earlier per-repository choices are replaced. The exception is a repository that was turned off on its own row, which remains off.

Individual tuning is still possible between those assignments. An admin can give one repository a different setting later, and the table labels that repository **Custom** to show that it departs from its organization.

The same row is the control for shutting an organization down. Clicking **Edit** and selecting **Off** turns off Code Review for the whole GitHub organization. That change also reaches the organization's repositories that were added singly, so adding a repository by hand doesn't exempt it.